Reconstructing a patient's health story before a primary care visit means working through a dense chart that spans a long period and piecing together notes, labs, vitals, medications and problem lists. For complex patients with several conditions managed over years, this chart prep consumed valuable time that could otherwise have gone to patient care. Elation Health, which makes an electronic health record and billing platform for primary care, addresses this burden with its Clinical Insights feature.